**Q: Our lab works on flies, worms, zebrafish and the occasional plant. Which reference genomes will the nextflow-development skill propose when we pull public sequencing data for those?**

A: The nextflow-development skill in Anthropic's bio-research plugin auto-suggests a genome from the organism of a GEO study, and its list of common organisms covers these four:

| Organism | Suggested genome |
|---|---|
| Drosophila melanogaster (fruit fly) | BDGP6 |
| Caenorhabditis elegans | WBcel235 |
| Danio rerio (zebrafish) | GRCz11 |
| Arabidopsis thaliana | TAIR10 |

A fruit fly study is therefore matched with BDGP6, a C. elegans study with WBcel235, a zebrafish study with GRCz11 and an Arabidopsis study with TAIR10. For any other plant or animal, check the full list in `scripts/config/genomes.yaml`.